**Q: Is a fallback credit token always accepted when I retry with it? I wasn't planning to write an error path for that.**

Plan for one, because the Claude API can reject a credit token on a fallback credit retry, which is a retry that carries such a token. The recovery pattern on Claude Platform has two parts. You step down through simpler retries after the rejection, and you make sure that server tools are not run twice along the way. The second part matters whenever your requests use server tools, so build that check into the retry logic from the start. The worked example "Recovering from a rejected fallback credit retry" shows the sequence with a sample and its result.